**`eval_extraction.py` in the Claude Cookbook knowledge graph guide**

`eval_extraction.py` is the standalone Python evaluation script for the guide's knowledge graph pipeline. Unlike the notebook's evaluation cell, which scores entities only, the script also scores relations, the edges between entities. It matches a relation on its (source, target) pair and ignores the wording of the predicate. Because of that lenient match, the relation recall it reports is an upper bound. Run it from the repo root:

```bash
uv run python capabilities/knowledge_graph/evaluation/eval_extraction.py
```